Two LSEG tools generate volatility surfaces in the option volatility workflow, and the asset type decides between them. A currency pair such as EURUSD calls for `fx_vol_surface`. An equity, an index or a futures underlying calls for `equity_vol_surface`. Claude is told to determine the asset type while gathering input, before the surface is generated, under the `/analyze-option-vol` command of the LSEG Financial Analytics Plugin.